`enabled` means something different depending on where it is placed in the `agent_toolset_20260401` entry, the built-in toolset of Claude Managed Agents (beta `managed-agents-2026-04-01`). Inside `default_config` it is the default for the whole toolset. Inside an item of `configs` it is the setting for the one tool given in that item's `name`. Both levels appear in this fragment, where the default is `true` and the two web tools are `false`:

```json
"default_config": { "enabled": true },
"configs": [
  { "name": "web_fetch", "enabled": false },
  { "name": "web_search", "enabled": false }
]
```